**Answer `wait` now or later?**

With async tools in the Claude API (on a supporting model), a tool loop has a timing decision each time Claude calls `wait`. Two situations call for an immediate answer. With nothing running, there is no result to wait for. With a second tool call in the same response, even a server tool or MCP connector call lacking a result, delay would postpone its first result because a single message covers all calls. In any other case, stay unanswered until the earliest of three events: a result is ready, the user writes, or time runs out. That delay is called holding the wait call.